Showing rather than only describing a correct call is possible for many Claude API tools: you attach example input objects to the definition using the `input_examples` property. This works for a custom tool of your own and for Anthropic-schema client tools such as the bash, memory or text editor tool. It doesn't work for server tools like web search, web fetch or code execution. The wait tool and the two client toolsets, `browser_toolset_20260801` and `computer_toolset_20260801`, are client tools that still reject it.